Edits to an agent do not reach a Claude Managed Agents (beta) scheduled deployment automatically. A deployment on version 3 of an agent stays on version 3 after the agent is updated, so its cron-triggered sessions keep using the older version. To catch up with the latest version, send a deployment update that repeats the existing agent ID in the `agent` field.